**Q: What does the Activity Feed capture about the person behind a Security posture attestation, and who gets to read it?**

An attestation is someone's recorded statement on the claude.ai Security posture page about how the organization stands on a control. When a person causes an attestation activity, the Compliance API Activity Feed records four details:

- their user ID
- their email address at that time
- the request's IP address
- the request's user agent

Any key that covers the organization and holds `read:compliance_activities` or `read:org_audit` can read all four. That access doesn't end when the person leaves the organization or when their account is deleted. These values are personal data, so tell the people who attest before you collect them.